**Q: I'm new to this. Apart from adding reasoning steps, what cleanup does Anthropic's prompt improver do on formatting and wording?**

Three of the methods that the Anthropic Console prompt improver uses deal with form, according to Anthropic's October 14, 2024 announcement. Example standardization converts a prompt's examples into a consistent XML format, for better clarity and processing. Rewriting reworks the prompt so that its structure is clearer, and it corrects minor grammatical or spelling issues along the way. Prefill addition prefills the Assistant message, meaning that it supplies text for Claude's side of the conversation in advance, in order to direct Claude's actions and enforce output formats. These three sit alongside the tool's other two methods, chain-of-thought reasoning and example enrichment.